**If fast patching is the goal, should we auto-update every dependency the moment a new version comes out?**

No. For routine dependency updates, Anthropic's post "Seven security projects for defenders to start now" (December 18, 2026) recommends pinning versions and waiting a reasonable period of time before adopting a new release. The reason is that immediate adoption can automatically ship a compromised package. The post also says to scan dependencies for known risks with a Software Composition Analysis (SCA) tool before upgrading. The waiting advice applies to routine updates. Security fixes to dependencies appear separately in the post, as an example of a change class that teams can pre-approve so it ships without a slow process like a change board.